**`Tool execution failed` and `Anthropic::Errors::AuthenticationError`**

`Tool execution failed`, seen in the Ruby client from the Model Context Protocol (MCP) tutorial "Build an MCP client", calls for verifying that the environment variables the tool requires are set. `Anthropic::Errors::AuthenticationError` in the same client concerns a different setting, the Anthropic API key: check that the `.env` file contains a valid `ANTHROPIC_API_KEY`.